A user who answers "use defaults" to the freshness question gets the default threshold table copied unchanged into the practice profile, while a user who supplies tighter numbers has those numbers replace the defaults. Either way, the thresholds for how long bundled reference material is trusted end up under the heading `## Freshness reminders`. That heading is inserted after `## Sources I trust` and before `## Installed starter pack`. Claude follows this placement under the cold-start-interview skill of the legal-builder-hub plugin, in the anthropics/claude-for-legal repository.